Marco, a backend developer at a language-tutoring startup, is writing a helper that changes a teammate's role in the company's Anthropic organization. His first draft puts the teammate's identifier inside the JSON body next to the new role, and he isn't sure that is where it belongs.

With the beta Update User endpoint of the Claude API, the person is identified in the URL. The endpoint is `POST /v1/organizations/users/{user_id}`, and it has a single path parameter, `user_id`, a string holding the ID of the User whose role is being changed. A User ID looks like `user_01WxYzAbCdEfGhJkMnPqRsTu`, which makes the request address:

```
https://api.anthropic.com/v1/organizations/users/user_01WxYzAbCdEfGhJkMnPqRsTu
```

Marco moves the ID into the path and leaves only `role` in the body, since `role` is the endpoint's one body parameter.